Forum threads have replies inside replies, and a developer archiving a hobbyist message board with Claude Sonnet 5 tries to capture that by pointing `replies` back at the whole schema:

```json
{
  "type": "object",
  "properties": {
    "author": { "type": "string" },
    "replies": { "type": "array", "items": { "$ref": "#" } }
  },
  "required": ["author", "replies"],
  "additionalProperties": false
}
```

The request goes through, but the nested replies never come out properly.

`"$ref": "#"` is a reference to the root schema. With structured outputs, the Claude Platform feature that makes output follow a JSON schema, the API accepts it outside `$defs` and `definitions` on Claude Mythos Preview and models numbered 5.5 or lower. Claude can't nest a value at that spot, though. The output holds an empty or invalid value there, and no error is returned. On Sonnet 5, the archive needs a schema that doesn't depend on this reference.